The earnings-analysis skill's report template, in Anthropic's anthropics/financial-services repository, calls for embedded charts in two page ranges. Pages 2-3 take 2-3 charts: quarterly revenue progression, quarterly EPS (earnings per share) progression and margin trends. Pages 4-5 take another 2-3 charts: key metrics trends, a comparison of guidance with Street (analyst) estimates, and revenue by segment or geography.